**Q: I installed the `anthropic` Python package and noticed it pulled in OpenTelemetry, but nothing gets recorded. Is it broken?**

It's working as designed. The package's only OpenTelemetry dependency is `opentelemetry-api`, an interface package that records nothing on its own. To capture spans, add `opentelemetry-sdk` and an exporter. The Claude Cookbook OpenTelemetry notebook of October 13, 2026, which requires Python 3.11+, installs this set:

```
pip install -qU "anthropic>=1.14.0" opentelemetry-sdk opentelemetry-exporter-otlp-proto-http python-dotenv
```

Here `opentelemetry-exporter-otlp-proto-http` supplies the OTLP exporter, and the notebook uses `python-dotenv` to load a `.env` file. You also have to register a global tracer provider with `trace.set_tracer_provider()` before the first call you want traced. SDK tracing was in beta as of that date.